**Is there a fixed list of things an MCP server can say it supports, or can I add my own?**

You can add your own. In the Model Context Protocol (MCP) 2026-07-28 schema, the `ServerCapabilities` type, which belongs to `server/discover`, describes the capabilities a server may support. It defines seven known fields, and each one is optional: `experimental`, `logging`, `completions`, `prompts`, `resources`, `tools` and `extensions`.

Those seven do not form a closed set, so any MCP server can define additional capabilities of its own. One caution about the known fields: `logging` is deprecated as of protocol version 2026-07-28 (SEP-2577), although it remains in the specification for at least twelve months.